If you edit Claude Code settings so that a declared plugin marketplace points to a different source, Claude Code fetches the marketplace again from the new location. The timing matters: this re-fetch isn't part of the startup load, which reads `installed_plugins.json` and the cache offline. It takes place once the session is underway, during the background check that Claude Code performs on declared marketplaces.